Screenshots were the first idea. A developer on a veterinary appointment app had reached the access step for the company's AWS account, lacked admin rights there, and planned to send the admin pictures of the screen to follow.

Commands are the better handoff. When the person linking a cloud account in Anthropic's Verification Portal isn't the cloud admin, they send the admin the setup commands. For AWS, clicking **Or use the AWS CLI** shows them. The developer copies the commands and passes them to an AWS account admin, who runs them in the account whose 12-digit ID was entered.

The message should say to leave the commands unchanged, because verification checks for exactly the setup that the portal shows. The result is a role named `AnthropicVerification`. Once the admin reports that the setup finished, the developer clicks **I've granted access** in the portal.